`incident-postmortem`, part of Anthropic's claude-tag-oncall plugin, pins its write-up by default as the incident's final pinned post, where it replaces the investigation status pin. As corrections come in, the postmortem is edited in place, and no extra copies are made. Two exceptions apply. The pin is skipped if the person asks not to have it, and when the person or the team's conventions keep write-ups elsewhere, the postmortem is written there with only a link posted in the channel.